`Retrieve` on `client.Models` is the single-model lookup of the Models API in the Anthropic C# SDK. Its argument is a model ID string, and the call is awaited. This example looks up `claude-opus-5-6`:

```csharp
var one = await client.Models.Retrieve("claude-opus-5-6");
```

It sits beside `client.Models.List()`, which covers a different need: `List` goes through the available models, while `Retrieve` targets the one whose ID is passed in.